# Worked example: getting a large branch through ultrareview in Claude Code

Ultrareview is a code review that Claude Code runs in a cloud session. You start it with `/code-review ultra` or the `claude ultrareview` subcommand, and it covers the diff between your branch and a base branch.

A developer runs `/code-review ultra` and gets this reply:

```text
Diff is too large for ultrareview: 812 files, 96,410 lines changed (limits: 500 files, 8,000 lines). Largest files: package-lock.json (41,904 lines), dist/bundle.js (18,210 lines), src/generated/api.ts (9,876 lines). Pass a closer base branch (`/code-review ultra <branch>`) to narrow the scope, or split the change.
```

**Reading the message.** It gives the diff's size, the limits in effect, and the files with the most changed lines. Here the diff is over both limits. The measured diff includes staged and uncommitted changes, not only commits.

**Cost so far.** The refusal came before the cloud session started. It used no free run and billed no usage credits.

**First remedy.** The branch was cut from `develop`, which is closer to the work than the base that was compared. Passing it limits the review to the diff against that branch:

```text
/code-review ultra develop
```

**Second remedy.** If the diff is still too large, the developer splits it into smaller branches and reviews each. The three named files come first: they account for 69,990 of the 96,410 changed lines, so they move to their own branch. The remainder would still exceed 8,000 lines and needs further splitting.

Opening a pull request doesn't avoid the check. The same limits apply, and that message begins `PR #<N> is too large for ultrareview` and gives the PR's file and line counts.